The maker of a data-cleaning agent on Claude Haiku 4.5 wrote middleware that counts tokens and appends a "you have this much left" note after each tool call. He also went looking for a request setting that would make the model notice its remaining space.

Neither is needed. Claude Sonnet 4.5 and Claude Haiku 4.5 have context awareness, meaning they track their remaining context window during a conversation, and it works automatically. No switch exists to turn on. The Claude API injects the tags on its own, and developers never send them. After each tool call, Claude Haiku 4.5 receives an update from the API like this one:

```xml
<system_warning>Token usage: 35000/200000; 165000 remaining</system_warning>
```

He can remove the middleware and should not copy this tag into his prompts. The budget is 200k tokens on both models, and image tokens are included in it.